**Q: My work laptop has a Claude device policy on it, and quick write dictation in Claude Desktop is off. I'm guessing I need an admin to enable it before I can use it. Is that correct?**

Yes. When a computer has a Claude device policy, quick write stays off until an admin turns it on. Quick write is the Claude Desktop feature, announced in beta on December 17, 2026, that types what you say into other apps at your cursor. The usual way to start it is to open Settings > Desktop app and turn on Dictate anywhere under Quick write, but on a machine with a device policy like yours, an admin has to turn the feature on first. Ask the admin who manages that policy.